One of a technician's overnight protein design steps on the institute's Slurm cluster has not produced results. He cannot tell whether it is still queued or has failed, and if it failed, why.

The cluster README for Binder Gauntlet, Anthropic's miniprotein binder design plugin, names two commands for this in Route B, where each GPU step is submitted as a batch job:

```
squeue -u $USER
sacct -j <id> --format=State,Elapsed,MaxRSS
```

Together they give a job's status and the reason for a failure, with `<id>` replaced by the job's id. The batch script also writes its log beside itself under `jobs/`. The README's rules for the Claude Code session say that after a failure it states in one line what went wrong and what will be different before resubmitting, and never sends the same command into the same failure.